The owner of a small agency is quoting a client for a 24-second spot and needs to know how many credits it would take to sharpen the finished video, at each output size the client might choose.

QuickDesign bills its Topaz upscaling model, `topaz-video-upscale`, by the second, and the rate depends on the resolution. The QuickDesign skill lists the rates as `720p=1cr/s`, `1080p=2cr/s` and `4k=8cr/s`, where `cr/s` means credits per second. At those rates the 24-second spot costs 24 credits at 720p, 48 credits at 1080p and 192 credits at 4K, so choosing 4K over 1080p quadruples the bill. These figures assume the 60fps option is off. The agency owner can confirm the live 4K figure from the terminal:

```bash
quickdesign cost topaz-video-upscale -d 24 -r 4k
```